After an acquisition, the team behind a warehouse inventory tool has to start using its new parent company's Anthropic organization. A developer points the existing Terraform configuration at the new organization, keeps the old state, and runs a plan.

Two outcomes are possible with the Anthropic Terraform provider when the organization changes. The provider can halt with the error `Resource belongs to another organization`. That stop doesn't cover every case, though: the plan may propose creating a resource again. Applying such a plan leaves the original resource outside Terraform, so the configuration no longer manages it.

The developer should therefore read the plan before approving it and look for create actions on resources that already exist. For each one, the team needs to decide what happens to the original, because Terraform won't be tracking it after the apply.